A value you wrote in a Claude Code settings file that appears to have no effect has usually lost to an override. One candidate is a different scope, since managed, local, project and user settings are merged, and `/status` lists the active sources. The other common candidate is an environment variable, because certain settings accept values from an additional layer made up of environment variables and command-line flags.